**Decision guide: choosing an error type in anthropic-sdk-rust**

The hand-written code of Anthropic's Rust SDK (the `anthropic` crate) follows error rules set out in the repository's CLAUDE.md. The starting rule is that a function returns the narrowest error it can fail with, without variants that it cannot return.

**What does the function do?**

| The function | It returns |
|---|---|
| sends a request | `CallError` |
| reads a response | `StreamError` or `BodyError` |
| only parses | `ParseJsonError` |

Every one of these types converts into `anthropic::Error`.

**Is this a separate family of failures?** If so, there are two permitted shapes. One is an enum that derives `thiserror::Error`. The other is an opaque `…Error` type with a `kind()` method. Either shape converts into `Error`, and it becomes `Other` unless a variant fits.

**Does the message include the cause?** That is allowed. When a message includes its cause, `source()` skips what the message repeats, using `error::source_after`. The skipped cause stays reachable, because `Error::downcast_ref` still finds it.

**Did the failure arrive as an event in a stream?** An error event in a stream is an `ErrorEvent`. This type has no `status()`, but its `kind()` follows the event's code or type. CLAUDE.md says that this rule takes the place of the shared rule under which such an event never gets the class for a status.